**Decision guide: choosing a primary scaffold for a social studies task**

The social studies reference of Anthropic's `k12-lesson-differentiation` skill, one of the skills included with Claude for Teachers, tells Claude how to select the main support, or primary scaffold, for below-level students. The choice follows three decisions.

**Decision 1: What kind of disciplinary thinking does the task require?** The thinking type determines the scaffold. Grade level does not.

| If students must work with… | The primary scaffold is… |
|---|---|
| Chronological reasoning / sequence | Annotated timeline or cause-effect chain organizer |
| Primary source analysis | Guided annotation frame (SOAPS or HAPP) |
| Geographic / spatial reasoning | Labeled map with structured guiding questions |
| Civic argument / claim-based reasoning | CER (Claim-Evidence-Reasoning) frame |
| Economic decision-making / trade-offs | Cost-benefit or scarcity organizer |
| Multiple perspectives / point of view | Two-column perspective organizer |
| Comparative / synthesis | T-chart or evidence synthesis matrix |

SOAPS stands for Source, Occasion, Audience, Purpose, Subject. HAPP stands for Historical context, Audience, Purpose, Point of view.

**Decision 2: Does the thinking span more than one category?** When it does, the instruction is to pick the scaffold for whichever part is the harder lift for below-level students. A task that involves reading a map and then arguing a claim, for instance, gets the CER frame if the argument is the harder lift, and the labeled map with guiding questions if the spatial reasoning is.

**Decision 3: Is a second scaffold justified?** The primary scaffold is chosen before anything else is added. A second one goes on the task only if it contributes a genuinely different mode. If it would ask the student to do the same cognitive work as the first, it is dropped.